**Could my fallback model get a smaller tool set than the primary one?**

No. In the server-side fallback beta on the Claude API, an entry in the `fallbacks` list accepts five keys: `model`, `max_tokens`, `thinking`, `output_config`, and `speed`. Adding `tools`, or any other key, returns a 400 error.

Every attempt is built from the original request plus that attempt's own entry, so `messages`, `system`, `tools`, `tool_choice`, and the remaining fields arrive unchanged. Nothing passes from one attempt to the next either. An override like this is valid:

```json
{"model": "<fallback-model-id>", "thinking": {"type": "disabled"}, "max_tokens": 1024}
```

One restriction applies inside `thinking`: an entry can't use the type `between_tools`.